CloudWatch Omni, listed by Anthropic under its full name Amazon CloudWatch Omni, is a partner destination for OpenTelemetry traces that the Claude API and the Anthropic SDK produce. Its stated use covers four activities for agents: building them, observing them, evaluating them, and optimizing them. OpenTelemetry is a vendor-neutral tracing standard, and the Claude traces sent to CloudWatch Omni describe Messages API requests, tool uses, and Managed Agents sessions, broken into spans such as a model request or a tool use.